**Q: Once the TRES cost basis calculation is triggered, Claude is meant to keep checking on it and show results without my asking again. True?**

A: True. After triggering a calculation, the tres-cost-basis skill in the TRES Finance plugin for Claude Code tells Claude to poll the status about every 10 seconds until `status` equals `DONE`. The status comes from the `costBasisGetStatus` GraphQL query. When the run is done, Claude is to move on automatically and show two things: the cost basis results per asset and the financial issues, a category that includes negative balances and missing fiat. The skill's stated aim for this step is that the user always has fresh results and understands the calculation state before viewing data.